**Q: I want to render Zoom Video SDK frames with OpenGL on Linux. How do the frames get onto the GPU?**

As three textures. The Linux Video SDK guide in the Zoom plugin, part of Anthropic's knowledge-work-plugins repository, shows a class `OpenGLVideoRenderer` that implements `IZoomVideoSDKRawDataPipeDelegate`. Its `onRawDataFrameReceived` callback gets a YUV420 frame, made of a Y (luminance) plane and U and V (chrominance) planes. Each plane is uploaded as its own `GL_LUMINANCE` texture with `glTexImage2D`: Y at full width and height, U and V at `width/2` and `height/2`. A shader then converts YUV to RGB on the GPU.

```cpp
glBindTexture(GL_TEXTURE_2D, yTexture_);
glTexImage2D(GL_TEXTURE_2D, 0, GL_LUMINANCE,
            width, height, 0, GL_LUMINANCE, GL_UNSIGNED_BYTE,
            data->GetYBuffer());

glBindTexture(GL_TEXTURE_2D, uTexture_);
glTexImage2D(GL_TEXTURE_2D, 0, GL_LUMINANCE,
            width/2, height/2, 0, GL_LUMINANCE, GL_UNSIGNED_BYTE,
            data->GetUBuffer());

glBindTexture(GL_TEXTURE_2D, vTexture_);
glTexImage2D(GL_TEXTURE_2D, 0, GL_LUMINANCE,
            width/2, height/2, 0, GL_LUMINANCE, GL_UNSIGNED_BYTE,
            data->GetVBuffer());

// Use shader to convert YUV to RGB on GPU
RenderWithYUVShader();
```